The Zoom Meeting SDK does not support bots, according to the AI Companion Integration guide in the partner-built Zoom plugin (anthropics/knowledge-work-plugins). The guide uses that SDK to control AI Companion features in embedded meetings, and it lists the bot restriction among its limitations. Its recommended alternative is RTMS, the SDK for live transcript streaming during meetings, whose real-time access requires approval from Zoom.